Deciding when the group meets, and which proposals it takes up first, does not require a group-wide consensus in the Model Context Protocol's Progressive Disclosure Working Group (WG). Both meeting logistics and scheduling and the prioritization of proposals inside the WG fall to the WG Leads, who act autonomously on them. Technical design, by contrast, is settled by consensus of the group.